**Why the Claude Cowork diligence prompt is built the way it is**

A data room diligence prompt for Claude Cowork rests on three choices. Categorizing documents by type first means extraction runs only on the material contracts, so the issues list isn't buried in noise. Naming change-of-control, assignment, and consent, which are the deal-triggering terms, makes the index actionable instead of exhaustive. Requiring a citation for every entry lets the deal team click through to the source document and section and verify each finding before it goes into the summary.